A Claude for Legal skill mode that handles overtime is expected to include the regular-rate formula, and one that handles patents is expected to include design patents. A passing "and also think about" reminder does not satisfy this; the skill text must contain the checklist itself. `CONTRIBUTING.md` in Anthropic's anthropics/claude-for-legal repository sums up this expectation with the directive "Put the doctrine in the skill."